**Checking async tools with a `user.message`**

A `user.message` sent during an open tool call is the test for async tools in a Claude Managed Agents (beta) session. One possible sequence, omitting status events, where `E1` is the ID of the call's event:

```text
agent.custom_tool_use      E1, deploy
user.message               "While that runs, draft the release note."
agent.message              the draft
user.custom_tool_result    E1
```

The agent's reply arrived ahead of the result here. Different orders are equally correct, so client logic mustn't depend on this one.